Grace's IT department keeps an approved list of models for Claude Code. Working on Opus 4.7 through the Anthropic API, she asks for quicker responses and is refused with "is not in your organization's allowed models". A colleague on Opus 5 with provisioned access has no such trouble.

Grace ran `/fast`, which turns on fast mode, the higher-cost, lower-latency setting. On the Anthropic API it switches you from most models without fast mode to Opus 5.5 by default. When the organization's `availableModels` allowlist excludes the model that `/fast` switches to, turning it on is refused.

Her colleague avoids this because his session already runs on an allowed model that supports fast mode, in research preview for Opus 5. There, `/fast` enables fast mode on the current model without switching. Grace can pick such a model with `/model` first, then run `/fast`.